If you use Claude Cowork for research, document, or browser tasks and want the tooling for that work to be your own, two routes are open. One is to customize what already exists, and the other is to build something new from scratch. Both routes apply to plugins in Claude, which Cowork uses for those three kinds of task.